Two questions come up repeatedly while probing Claude models at different effort levels to cut cost. What can be trusted from a configuration evaluated only once? And did the move to higher effort change anything for this model family? One measurement helps with both. It belongs, with output tokens and tool rounds, to the per-case telemetry that stays honest on a single run, and comparing it before and after an effort increase shows whether the setting had an effect. That measurement is realized thinking tokens per case.